**Total beginner here. Delegating feels like a tool call, so do my helper agents go in the coordinator's `tools[]` array in Claude Managed Agents (beta)?**

Reasonable guess, but no. The roster, meaning the set of agents a coordinator can delegate to, is declared in `multiagent`, a top-level field of the coordinator agent. It isn't an entry in `tools[]`, and it isn't an argument to `sessions.create()` either.

You don't need to add delegation tools yourself, because the coordinator is given them automatically and decides when to use them. Set `multiagent` on the agent, then create one session that references that agent. The SDK adds the `managed-agents-2026-04-01` beta header on `client.beta.agents.*` and `client.beta.sessions.*` calls, and multiagent needs no additional header.